**Enterprise Admin Console: limits of the Claude Code sign-in**

The Enterprise Admin Console can administer settings for Claude Code in the terminal and in VS Code, but on its own it can't require developers to sign in to the organization. The console settings that Claude Code applies at sign-in are a client-side control, not a security boundary. A developer who signs out, or who never signs in, can go on using Claude Code with their own provider, Claude login, or API key, and none of the organization's console settings apply to that use.